A doctoral student, Farida, sets a kitchen timer whenever she starts working with Claude on her paid plan so she can guess when her allowance will return. She also wants to know whether enough is left to start editing another chapter tonight. Claude already shows this. She can open Settings > Usage, at claude.ai/settings/usage, and look under Current session. That area covers the five-hour limit, the cap on usage within a five-hour period that starts with her first message, and it displays how much she has used and the time remaining. The same Settings > Usage page lists her next weekly reset time, which is the fixed time each week, assigned to her account, when her weekly limits reset.